Lucía runs conversation classes through a Linux app that already shows live captions. She asks her developer how to tell the captioning which tongue the class will be speaking, and which choices exist at all.

With the Zoom Video SDK for Linux, both answers come from the Live Transcription Helper, the object that provides real-time speech-to-text. The singleton-hierarchy guide in the partner-built Zoom plugin (anthropics/knowledge-work-plugins) uses two steps. First, `getAvailableSpokenLanguages()` returns the list as an `IVideoSDKVector<ILiveTranscriptionLanguage*>*`. Second, the chosen entry's `getLTTLanguageID()` value goes to `setSpokenLanguage()`.

```cpp
IZoomVideoSDKLiveTranscriptionHelper* trans = video_sdk_obj->getLiveTranscriptionHelper();
IVideoSDKVector<ILiveTranscriptionLanguage*>* langs = trans->getAvailableSpokenLanguages();
trans->setSpokenLanguage(langs->GetItem(0)->getLTTLanguageID());
```

In this snippet, `video_sdk_obj` is the SDK singleton, and `GetItem(0)` picks the first language in the list. Lucía's developer would pass the index of the language her class uses. The setter takes the language's ID rather than the language object.